**Q: I found SEP-2322 on the MCP site and it says "Final". Can I implement my server straight from it?**

Use it to understand the design, but not as your requirements list. SEP-2322, titled "Multi Round-Trip Requests" (MRTR), is a Standards Track proposal for the Model Context Protocol (MCP). It was created on 2026-02-03 and has reached Final status. At that point it became a historical record of the design as it was accepted, so any protocol changes made after finalization do not appear in it. For authoritative requirements, check the current MCP specification and its changelog, and follow those wherever they differ from the text of the proposal.